A developer building a support assistant for an appliance maker sends the same long product manual to Claude with every customer question. Only the question changes, yet the manual is processed again on each call.

Prompt caching on the Claude Platform is meant for this pattern. It stores content that gets reused across requests, so the model doesn't reprocess it every time. Anthropic's August 2026 cost guide recommends turning it on when the same reference material is sent with every call.

The saving comes on cache hits, when a request reuses the stored content. Cache hits cost a fraction of the normal input rate, and the exact price differs by model, so no single figure holds for all of them. Caching documentation is at docs.claude.com.